Picture a web app whose browser code posts a prompt to your backend together with an identifier, which the backend forwards to the Claude API unchanged. Anyone who edits that identifier can send traffic under a different end customer's user profile. The safe design has the backend determine who is signed in and fetch the stored value from its own customer record, ideally inside a single shared component such as a gateway or API client wrapper. The value that needs this protection is the user profile ID, which begins with `uprof_`.